**`/tasks` and the Background tasks pane**

The `/tasks` command in the Claude Code VS Code extension and the **Background tasks** pane in the desktop app are where you see or stop an MCP task, a long job such as a report export that a Model Context Protocol (MCP) server runs itself. The task becomes available there once the server accepts the job. MCP tasks in both places need Claude Code v2.1.331 or later and a session that fetches feature flags.